# Walkthrough: A Status Reducer for Workflow Runs in Ruby

This Ruby method turns Claude Managed Agents (beta) events, parsed from JSON into hashes, into one status for each workflow run. A workflow run is one execution of a program that an agent wrote to coordinate other agents.

```ruby
def apply_event(statuses, event)
  id = event["workflow_run_id"]
  case event["type"]
  when "workflow_run.created"        then statuses[id] = :open
  when "workflow_run.status_running" then statuses[id] = :running
  when "workflow_run.status_idle"    then statuses[id] = :idle
  when "workflow_run.status_ended"   then statuses[id] = :ended
  when "workflow_run.error"
    warn "#{event["error"]["type"]}: #{event["error"]["message"]}"
  end
end
```

**Why `:open` differs from `:running`.** Work can begin a while after `workflow_run.created`. The signal to show "running" is `workflow_run.status_running`, sent when the work starts and again on every resume from a budget pause.

**Why `:idle` can follow `:open` directly.** Idle means paused. If the agent starts a run once the session's budget has been reached, the run starts idle and might send `workflow_run.status_idle` first. Raising or removing the budget sets it running, unless an interrupt paused it as well.

**Why `:idle` has no cause attached.** The event doesn't state why the run paused.

**Why the error branch changes no status.** `workflow_run.error` reports an error of a run or a start that the server refused, and its `message` is safe to log. When `id` is `nil`, no run started. Otherwise the run stays tracked until `workflow_run.status_ended`. A run that ends in `error` receives this event, carrying the same error, before that final one.

**Where the reducer can lag.** A pause at the budget sends `status_idle`, but a pause after an interrupt might send no event, and the resume after an interrupt might skip `status_running`. Around interrupts, treat the stored value as the last reported status.